`google-sheets-data-cleaning` is among the skills in Google Sheets Skills - Automations.app, a Claude marketplace plugin from Automations.app listed in the Databases category. It is for cleaning messy Google Sheets exports. The cleaning follows reproducible rules, and the listing names four things those rules address: types, dates, blanks and duplicate rows.